**Q: I figured the course's Retriever class accepts whatever you hand it, since the short snippet has no checks. Does the notebook version guard against bad arguments?**

It does. The notebook version of the Python `Retriever` class, which coordinates several search indexes in the multi-index RAG pipeline from Claude Academy's course on Claude with Google Cloud's Vertex AI, raises errors in four situations:

- No indexes are given.
- The query text is not a string.
- `k`, the number of top results to return, is not positive.
- `k_rrf`, the constant for Reciprocal Rank Fusion (the rank-based method that merges the result lists), is negative.

The last two checks differ slightly: `k` must be above zero, while the `k_rrf` check rejects negative values. The defaults in `search(self, query_text, k=1, k_rrf=60)` satisfy both conditions.